`contradicted_by` is what the `data-consolidate` skill in Claude for Manufacturing attaches to a Class 6 (genuine one-sided) record when another data source contradicts it. An example is a closed production work order with no MES output that is cited on an NCR (nonconformance report), on inspection rows or by a lot. The record keeps class 6, and `contradicted_by` names the contradicting source and record, as in `quality_ncrs.csv NCR-2026-0141`. Consumers route it as an exception, never to "Checked, nothing wrong". Only evidence of the missing activity itself contradicts; downtime or maintenance on a machine with no production does not.